**Using `evaluated_at` as a cutoff for admin changes**

*Experienced with sync jobs, new to the Compliance API. I want to treat every admin change made before `evaluated_at` in a Security posture response as already included. Sound logic?*

That cutoff is too tight. `evaluated_at` is the time of your call, when the endpoint evaluated every security control for the organization. It carries no promise about very recent edits: a change from the last few minutes might not show.

Take this value:

```json
"evaluated_at": "2027-02-09T09:00:02.417305Z"
```

If an admin turned on single sign-on at 08:59, the `sso_enabled` control in that response could still show the earlier `current_value`. Treat changes made shortly before the timestamp as unconfirmed, and check them against a later call to `GET /v1/compliance/organizations/{organization_id}/security_posture`.